OpenText SDP is, according to its Claude marketplace listing, the official Model Context Protocol (MCP) server for OpenText delivery products. The listing says the server is "embedded directly inside the product, with no local proxy or additional process required." In practice this means the MCP server is part of the OpenText product itself, and a user does not have to run a separate proxy or extra process to use it.